The `enabled` option is a boolean that switches a Model Context Protocol (MCP) tool on or off in the Claude Messages API's MCP connector, which is in beta. Its default is `true`. It appears inside an `mcp_toolset`, the `tools` entry for one server, in either of two spots: `default_config`, where it covers the whole set, or a tool's entry in `configs`, where it covers only that tool. This toolset uses both:

```json
{
  "type": "mcp_toolset",
  "mcp_server_name": "google-calendar-mcp",
  "default_config": {"enabled": false},
  "configs": {"list_events": {"enabled": true}}
}
```